**I've fine-tuned plenty of models and care about what happens around the run. With the Hugging Face Skills plugin, I believe I can watch training live and convert the result for local use. Correct?**

Yes, both appear among the key features in the plugin's Claude marketplace listing. Real-time training monitoring covers the first, and GGUF conversion for local deployment covers the second, GGUF being the format the model is converted to. The listing names three more key features of Hugging Face Skills: automatic model saving to the Hugging Face Hub, cost estimation tools, and multi-GPU support. Training itself is described as using TRL with cloud GPU infrastructure.